**For the Version column in our Agent Skills registry, I've been entering the newest version anyone has uploaded. Correct? And does Owner mean the original author?**

Both need adjusting. In an internal registry of Agent Skills, Version is the version currently deployed. If production is pinned to a specific version, that can be older than the newest upload. Owner is the team or individual responsible for maintaining the Skill, so record whoever holds that responsibility, even if someone else wrote the first draft. While you're editing, check Purpose as well: it should name the workflow that the Skill supports, such as formatting sales reports. Dependencies and Evaluation status complete the set of five fields.